A bookkeeping service for food trucks has month-end reconciliations in progress when attempts to open further agent sessions begin to fail. The owner has two worries: what changed, and whether the reconciliations under way will lose the tool option as well.

The 400 response reads `is not available for this session`, with the code `async_tools_unsupported`. In Claude Managed Agents (beta, header `managed-agents-2026-04-01`), this means Anthropic doesn't offer async tools to the caller, doesn't offer them for the session's configuration, or has stopped offering them.

The sessions already created are unaffected by that last case: if Anthropic stops offering async tools for new sessions, existing ones keep them. For new sessions, leave out the `async_tools` field (`asyncTools` in Java and PHP, `AsyncTools` in C# and Go), or contact support.